`SendFeedbackInput` and `SendFeedbackOutput` were removed in version 0.3.347 of the Claude Agent SDK for TypeScript. The two types described the `SendFeedback` tool, and they were dropped because that tool is gone. Code that still refers to either type name needs those references deleted when it moves to 0.3.347 or later.